A product engineer at a consultancy keeps rewriting the instructions for an assistant that builds presentations, and she cannot tell whether each rewrite helps. She wants guided practice in measuring results before making more changes.

Eval-Driven Agent Development is a hands-on workshop on this problem. It lives in the `eval-driven-agent-development` folder of the GitHub repository anthropics/cwc-workshops. Participants first build an eval, a set of checks on an agent's output, for a Claude Managed Agent that generates slide decks. They then iterate the agent against that eval and see what it reveals.

She should know the status of the files before relying on them. The workshop's README opens with the notice "Workshop materials. Not maintained and not accepting contributions." She can work through the exercises, but nobody is keeping them current and a fix she sends back will not be accepted.